A video-streaming company uses Claude Platform on AWS and wants its transcoding-support agent to run commands in its own containers. An engineer generates an environment key in the Claude Console, hands it to the worker, and finds that it doesn't work.

Self-hosted Claude Managed Agents environments, where your worker process executes the agent's tools, are supported on Claude Platform on AWS. Authentication is different there, though: Console-generated environment keys don't work against the AWS endpoint.

The worker has two valid ways to authenticate. It can use AWS IAM with SigV4 request signing, or an API key generated in the AWS Console. The engineer also needs to attach the `AnthropicSelfHostedEnvironmentAccess` managed policy to the worker's principal, the AWS identity it runs as. One limit affects the design: on this platform, memory stores cannot be attached to sessions on self-hosted environments, and such a request is rejected at session create.